`redirectPort` is an integer attribute of `inferenceVertexWorkforceOidc` in Claude Desktop on 3P. It fixes the loopback port for the Workforce Identity sign-in redirect; when it is unset, the app uses a free port each time. Leave it unset for Entra ID, which accepts any loopback port. Set it for a provider that requires an exact port match, such as Okta, and register `http://127.0.0.1:<port>/callback` there, or `http://localhost:<port>/callback` if `redirectHost` is `localhost`.